**`status: "running"` tool results block compaction**

`status: "running"` can appear on a `tool_result` block when an application uses async tools with the Claude Messages API. A request that sets the `compaction` parameter returns a 400 error if its `messages` contain such a block. That parameter triggers on-demand compaction, the beta (header `compact-2026-09-04`) that returns a conversation summary. The restriction depends on the block's presence. It holds for as long as the block stays in `messages`, even after the tool has finished.